**Claude Managed Agents sessions and end-customer attribution**

Sessions in Claude Managed Agents take no notice of `anthropic-user-profile-id`. On Messages API requests, that header names a user profile, the `uprof_` record that stands for one end customer and lets a safety restriction or ban apply to that customer alone. Since a Managed Agents session disregards it, the session's usage isn't attributed to any end customer. If your product serves end customers through Managed Agents, get in touch with your account team.